# One room or the whole account: comparing Zoom Rooms API paths

Several Zoom Rooms API operations come in a single-room version and a version with no room identifier. The Zoom plugin for Claude, in the anthropics/knowledge-work-plugins repository, lists both in its `rooms.md` reference. The names in parentheses are operation IDs, the identifiers that Zoom's OpenAPI document gives each call.

| Subject | Single room | Account level |
|---|---|---|
| Read profile | `GET /rooms/{roomId}` (`getZRProfile`) | `GET /rooms/account_profile` (`getZRAccountProfile`) |
| Update profile | `PATCH /rooms/{roomId}` (`updateRoomProfile`) | `PATCH /rooms/account_profile` (`updateZRAccProfile`) |
| Read settings | `GET /rooms/{id}/settings` (`getZRSettings`) | `GET /rooms/account_settings` (`getZRAccountSettings`) |
| Update settings | `PATCH /rooms/{id}/settings` (`updateZRSettings`) | `PATCH /rooms/account_settings` (`updateZoomRoomAccSettings`) |

The right-hand column is the complete Zoom Rooms Account tag, which has four operations. The two columns part ways on deletion: `DELETE /rooms/{roomId}` (`deleteAZoomRoom`) deletes a single Zoom Room, while the account profile and account settings are listed with `GET` and `PATCH` only.

The `events` paths look like another room-versus-account pair, but their purposes differ. With an identifier, `PATCH /rooms/{id}/events` (`ZoomRoomsControls`) is the call for using Zoom Room controls. Without one, `PATCH /rooms/events` (`manageE911signage`) updates E911 digital signage, so it is a signage call rather than an account-level form of room controls. A second signage call also carries no room identifier: `GET /rooms/digital_signage` (`listDigitalSignageContent`) lists digital signage contents. Both signage calls belong to the Zoom Rooms tag, not the Zoom Rooms Account tag.